Keeping an agent's verdicts and its audit history does not call for a second database next to the one used for retrieval. A single MongoDB Atlas cluster can answer the agent's searches, store each decision, and hold an append-only audit trail, acting as system of record and audit backbone at once. The human-in-the-loop fraud-review agent in the Claude Cookbook, which runs on Claude Managed Agents, is built in this way.